**Images coming back from MCP tools in Rust**

An MCP tool result can contain an image as well as text since version 0.3.0 (2026-12-18) of the Anthropic SDK for Rust. Rust code that treated every item of `mcp_tool_result` content as text must now inspect the type of each item, because the beta types allow text blocks and image blocks. To use the feature, replace older MCP beta headers with `mcp-client-2026-11-21`.